A simple spreadsheet is something Claude's Sonnet model handles well. An inherited financial model is different when its tabs depend on each other, so that one changed assumption cascades across several sheets. Such a model benefits from deeper reasoning, which pays off in fewer formula errors, better pattern recognition and polished output files, though each response takes longer. For that situation, the model to choose is Opus 5.5.